**How to write a system prompt that tells Claude when to search**

In the Claude API, `tool_choice={"type": "auto"}` leaves Claude free to call one of the supplied tools or to answer without any. The Claude Cookbook "Tool choice" notebook (published May 15, 2024), which runs on Claude Haiku 5.5 (`claude-haiku-5-5`), warns that Claude can often be over-eager to call tools in this mode. A detailed prompt is the remedy, because it helps Claude work out when a call is warranted and when it is not.

The notebook's example offers a single tool named `web_search` (a stand-in that only pretends to search) and steers it in four steps.

1. State the default, which is to answer from existing knowledge.
2. Limit searching to questions that Claude cannot answer with confidence.
3. Supply the current date.
4. Say what to do with questions that appear to concern future events.

In Python, an f-string inserts the date each time the prompt is built:

```python
from datetime import date

system_prompt = f"""
Answer as many questions as you can using your existing knowledge.
Only search the web for queries that you can not confidently answer.
Today's date is {date.today().strftime("%B %d %Y")}
If you think a user's question involves something in the future that hasn't happened yet, use the search tool.
"""
```

Test the prompt with a pair of similar questions, one that should trigger the tool and one that should not. With this prompt and `auto`, `claude-haiku-5-5` answered "Who won the superbowl in 2022?" from its own knowledge and made no tool call. Asked "Who won the most recent Super Bowl?", it called `web_search` with the topic `'Super Bowl LX winner February 2026'`.